A computer science student inherits an old agent project built as a long flowchart, with every step fixed in advance, and wonders whether people still design agents this way. Anthropic's July 22, 2026 article on Outtake, which built the Recon Agent cyber investigator on Claude, describes a shift.

In the early days of agents, the article says, builders scripted behavior ahead of time with hardcoded, deterministic, step-by-step paths. The purpose was to keep the agent from going off the rails. Those elaborate workflows are now being replaced by a harness, which the article defines as a supportive environment of memory, tools, skills, and guardrails.

Outtake's own design shows the idea in practice: the team constrained the Recon Agent tightly at the orchestration level and left it free to improvise whenever judgment was required.